**Running a tool that Claude discovered**

Executing a discovered tool takes no special handling in the Claude API. Suppose `claude-opus-5-6` is asked about San Francisco's weather, finds the deferred `get_weather` tool through tool search, and calls it with the ID `toolu_01XYZ789`. The application executes `get_weather` and sends back a `tool_result` for that ID in a user message, following the standard tool use routine. The signals to act on are the familiar ones: a `stop_reason` of `"tool_use"` and a content block of type `tool_use`. Tool search works this way across Claude 4.5 and later models.